Anthropic's classification recipe is a cookbook resource located at https://platform.claude.com/cookbook/capabilities-classification-guide. It provides more example code and detailed evaluation guidance for classification with Claude, which applies to tasks such as routing customer support tickets. The recipe also details an approach that uses a vector database and similarity search to retrieve the most relevant examples for a given query.